Legacy ZDR (Zero Data Retention) workspaces can use a Claude model that requires data retention only if Anthropic has authorized the organization to use that model under Legacy ZDR. Without the authorization, requests to the model fail. Two alternatives exist. One is a workspace that uses Enterprise Frontier Safeguards (EFS), Anthropic's beta ZDR offering with customer-owned storage. The other is a workspace on Anthropic-managed storage, where Anthropic stores encrypted copies of prompts and responses.